On a museum audio-guide authoring tool written in C#, the curator watches a script appear as the agent writes it. The developer tracks by hand which fragment belongs to which part of the reply, and paragraphs keep merging.

Claude Managed Agents (beta, header `managed-agents-2026-04-01`) previews text through event deltas: an `event_start` announces an upcoming `agent.message`, and each `event_delta` names the content block it extends in `delta.index`. That position is what the hand-written tracker is losing. Every Claude SDK that supports event deltas ships an accumulator helper that does the `index` bookkeeping, and in C# and Go the field is spelled `Index`. The developer can drop the custom tracker and feed events to the helper.

The accumulated text is still only a best-effort preview. The buffered `agent.message` that follows is the authoritative record and should replace it on screen.